Consider an integration whose output limit was tuned to fit replies produced with no thinking. When Claude Sonnet 5.5 thinks before answering under that same limit, part of the allowance goes to the thinking, even if none of it is visible in the response, and the answer may stop short. The parameter to resize is `max_tokens`, which has to be large enough for the thinking and the expected reply combined.